The release manager at a small fitness-coaching company is about to ship a Mac app with a newer copy of Zoom's video toolkit. She asks what to hold steady and what to check again.

The partner-built Zoom plugin for Claude covers both in the compatibility notes of its macOS Video SDK versioning reference. The first piece of advice is to keep desktop framework integration and signing settings stable per release. Within one release, her team should leave alone the way the SDK's frameworks are integrated and the settings used to sign the app.

The second applies after an upgrade of the Zoom Video SDK for macOS: "Revalidate framework linkage and app entitlements after upgrades." Once the new SDK is in place, her checklist gets two items, confirming that the frameworks still link correctly and confirming the app's entitlements, the permissions the app declares.